Owen builds tooling for a newsroom's web team. He has written four long paragraphs explaining when the helper in his Claude Code plugin should step in, and he wonders how much text that explanation can hold and how much is sensible.

The text belongs in the agent's `description` field, which defines when Claude should trigger the agent. The plugin-dev toolkit's agent-development skill says a description must be 10-5,000 characters long and must include triggering conditions and examples. It calls 200-1,000 characters with 2-4 examples best.

The skill treats this as the most critical field, because it is loaded into context whenever the agent is registered so the harness can decide when to dispatch. Owen trims his text to the skill's format and moves the detail into the body:

```
Use this agent when [conditions]. Typical triggers include [scenario 1 in prose], [scenario 2 in prose], and [scenario 3 in prose]. See "When to invoke" in the agent body for worked scenarios.
```